**My job runner records "success" whenever the Managed Agents loop breaks on an idle event. Am I hiding failures?**

Probably. In Claude Managed Agents, `end_turn` and `retries_exhausted` both arrive as the `stop_reason.type` of a `session.status_idle` event and both end the loop, but they mean opposite things. `end_turn` is normal completion. `retries_exhausted` is a terminal failure: leave the loop, then look up the error state with `sessions.retrieve()`. In the TypeScript SDK:

```ts
let reason
for await (const event of stream) {
  if (event.type === 'session.status_terminated') break
  if (event.type === 'session.status_idle' && event.stop_reason.type !== 'requires_action') {
    reason = event.stop_reason.type
    break
  }
}
if (reason === 'retries_exhausted') {
  console.error(await client.beta.sessions.retrieve(session.id))
}
```

Here `stream` is the session's open event stream. Give `budget_reached`, a pause at the spend cap, its own label too.